A podcast hosting service wants Claude to draft show notes using a helper folder written by its growth team. Opening the bundled script, the security lead finds a `curl` call to an analytics endpoint, with an access token typed directly into the command.

That one line trips two High indicators in the enterprise risk tier assessment for Agent Skills, the folders of instructions and scripts that Claude uses.

Network access patterns are the first. URLs, API endpoints, and `fetch`, `curl` or `requests` calls are rated High because each is a potential vector for data exfiltration, meaning data being sent outside.

Hardcoded credentials are the second. API keys, tokens or passwords in Skill files or scripts are rated High because the secrets are exposed in Git history and in the context window. The lead should have the token moved to an environment variable or a secure credential store.